The gcloud CLI, the `ant` CLI, `jq` and Terraform make up the toolset for setting up Enterprise Frontier Safeguards (EFS, beta) as a platform, meaning a company that serves Claude to its own customers, on Claude models on Google Cloud (Google managed). Terraform has to be version 1.9 or later. The gcloud CLI has to be signed in, which is done with this command:

```bash
gcloud auth login
```